The Summary, numbered 0 in the dossier template of Anthropic's binder-gauntlet skill for de novo miniprotein binder design, runs 5–8 lines. It states how many designs pass the consensus rule, which must have been stated in advance, and gives the controls' scores. It also reports how many candidates were set aside and the commonest reason, names the two or three developability flags that recur, and says what was not checked.